**Does `mcpdo private` lock my MCP connections away so other programs on my account can't touch them?**

It separates connections, but it is not a security boundary against other processes running as you. By default, every shell that runs the experimental `mcpdo` client shares one daemon, so a connection opened in one terminal is usable in another. To give the current shell its own daemon and connections, run:

```bash
eval "$(mcpdo private)"
```

This exports `MCP_INSPECTOR_DAEMON_DIR` and `MCP_INSPECTOR_DAEMON_TOKEN`, which point that shell at a separate daemon. Use it to keep one project's connections apart from another's, and don't rely on it for protection from software running under your own user.